**"My agent already has a tool called `wait`"**

That custom tool won't serve for async tools on the Claude API, and it can't stay under its current name either, because `tools` may not contain both it and the real wait tool. Rename yours first. Then add the entry that the API recognizes:

```json
{ "type": "wait_20261101", "name": "wait", "max_wait_seconds": 600 }
```

The wait tool is the one with the name `wait` and the type `wait_20261101`.